**Q: Why is the Zoom Video SDK built around singletons and callbacks? What do I gain from it?**

The SDK Architecture Pattern guide in the partner-built Zoom plugin, found in Anthropic's knowledge-work-plugins repository, gives four reasons. First, singletons provide one instance per feature, so you have no object lifecycle to manage. Second, the observer approach delivers events through delegate callbacks, which keeps the code decoupled and event-driven. Third, objects are arranged in a tree that you navigate, and that makes access patterns predictable. Fourth, the same pattern appears everywhere in the SDK, a benefit the guide phrases as "Learn once, apply everywhere." These are the guide's own arguments for the design.